Ingrid, a release manager, is scripting the life cycle of her team's deployed agents: set one up, look it up, change it, list them all, and finally take an old one out of use. She got stuck looking for a call that removes one.

The Anthropic Python SDK manages Managed Agents deployments through the beta resource `client.beta.deployments`, using `BetaManagedAgentsDeployment` objects.

```python
deployment = client.beta.deployments.create(**params)
deployment = client.beta.deployments.retrieve(deployment_id)
deployment = client.beta.deployments.update(deployment_id, **params)
page = client.beta.deployments.list(**params)
deployment = client.beta.deployments.archive(deployment_id)
```

With `client` as the SDK client and `params` as request parameters, `create` POSTs to `/v1/deployments` and `update` POSTs to `/v1/deployments/{deployment_id}`. No delete method is listed for deployments. The resource does have `archive`, which POSTs to `/v1/deployments/{deployment_id}/archive`.